**Q: Graph's built. How do I actually ask Claude questions about it?**

Turn the relevant part of the graph into text and put it in the prompt. The Claude Cookbook knowledge graph guide picks a subgraph, such as the nodes within two hops of a center entity, and serializes it as triples: subject, predicate and object, one per line. In Python with NetworkX, where `G` is the graph and `nodes` is the chosen set:

```python
sub = G.subgraph(nodes)
lines = [f"({s}) --[{d['predicate']}]--> ({t})" for s, t, d in sub.edges(data=True)]
graph_context = "\n".join(sorted(set(lines)))
```

The triples go inside `<graph>` tags in a prompt to `claude-sonnet-5-5` that begins "Answer using only the knowledge graph below. Cite the specific edges that support your answer." For comparison, the guide first asks the same question with no graph context.